**Each run gets its own $20**

Suppose a Claude Managed Agents (beta) deployment starts three sessions and each should pause at around $20 of list cost, meaning consumption priced at public list rates. Every session receives a separate copy of the cap, so together they can spend well beyond $20; the total across runs is not what is limited. The setting behind this is the deployment's `budget`, sent at creation or in an update, with the amount in cents:

```json
{
  "budget": {
    "type": "limit",
    "max_list_cost": { "amount": "2000", "currency": "USD" }
  }
}
```